**Any built-in debugging switch for requests in Anthropic's Go library, before I start scattering print statements?**

Try `option.WithDebugLog(nil)`. It's a request option in the Anthropic Go SDK that can be helpful while you debug requests to the Claude API. Like the other functions in the `option` package, it returns a `RequestOption`, so you can choose how widely it applies. Supply it when constructing the client to cover everything that client sends:

```go
client := anthropic.NewClient(
	option.WithDebugLog(nil),
)
```

If only one call is misbehaving, leave the client as it is and add `option.WithDebugLog(nil)` after the params argument of that call, for example on `client.Messages.New()`. The option comes from `github.com/anthropics/anthropic-sdk-go/v2/option`.